**Q: My Zoom meeting listener gives C2259, "cannot instantiate abstract class". I'm guessing I skipped some callbacks that the interface insists on. Is that it?**

Yes. According to the Windows build-errors guide in the Zoom plugin for Claude, this error means your class lacks implementations of pure virtual methods, the ones marked `= 0` in an SDK interface. The guide shows these symptoms:

```
Error C2259: 'MeetingServiceEventListener': cannot instantiate abstract class
Error: pure virtual function "IMeetingServiceEvent::onUserNetworkStatusChanged" has no overrider
Error: pure virtual function "IMeetingServiceEvent::onAppSignalPanelUpdated" has no overrider
```

The "has no overrider" lines name the methods that are missing. The guide's fix is to implement all of the pure virtual methods that the Zoom Windows SDK interface declares.